Which Terraform resource you need for Claude Tag (beta, Claude Enterprise organizations only) depends on the job. To attach a Bundle to a Slack channel or workspace, declare `anthropic_beta_claude_tag_bundle_target`. Controlling settings for a Slack workspace calls for `anthropic_beta_claude_tag_slack_workspace`. Setting up a channel, changing its settings, or removing it is the work of `anthropic_beta_claude_tag_slack_channel`. Those three make up the Anthropic provider's Claude Tag resources.